**`e.tier` and `e.uses.calls` in Claude Code's `plugin.register` event**

`e.tier` and `e.uses.calls` are fields of `plugin.register`, the event a Claude Code mod receives when another mod (a code-running plugin) is about to load. `e.tier` says where that mod would run: `prepend`, `user`, `append`, or `builtin`. Every mod a person installs is `user`. `e.uses.calls` lists the mods API methods it calls, each written `namespace.method` such as `process.run`, without the `$.` that `claude plugin validate` prints.

```javascript
const blocked = e.uses.calls.filter((call) => call === 'process.run')
if (e.tier === 'user' && blocked.length > 0) { /* act on it */ }
```